Whether sessions should auto-extend on activity or have a hard timeout is a trade-off between security and user experience (UX). Auto-extension is better for UX but may keep sessions open longer, while a hard timeout is more secure but might frustrate active users. This dilemma is the illustrative, invented scenario in the README for Anthropic's learning-output-style plugin, where Claude presents both sides and leaves `handleSessionTimeout()` in `auth/middleware.ts` for the user to write.